Counting tool calls per chat should have been simple for the developer of a ski resort's reporting page, but her totals run low for claude.ai conversations.

Her server receives Inference hooks events from a Claude Enterprise organization with **Validate tool calls** on. A `tool_call` event fires before the tools in Claude's response run, yet it might omit calls to some of claude.ai's own tools, such as those that:

- list, search for or suggest connectors, plugins or skills
- suggest starting research or turning on web search
- search for other tools
- switch to a larger model
- end the chat
- give Claude the user's local time
- read the user's own past chats and saved memory

These calls and their results stay in the conversation. She can pick them up from that conversation's next `prompt` event, if there is one.